A software vendor that builds Claude into its product may prefer that business customers fund their own usage. That works for a customer with a Claude organization that pays Anthropic directly, since Anthropic can bill that organization for the requests made on the customer's behalf. The feature that the vendor needs is called Linked billing. It comes from Claude Platform OAuth, a prerelease (beta) service, so the vendor should weigh that it might not suit production use.